**Four misreadings of hill-climb bookkeeping, corrected**

Teams that run `/claude-api hillclimb`, the loop of changing a Claude-powered app and rescoring it on a fixed eval, tend to get the following points wrong.

**"An existing results folder has to be rebuilt in the default layout."** It does not. A directory and layout left by an earlier eval stay as they are. The condition concerns the data: every run must give, for each case, the whole transcript, `model`, `usage` and the grade dict, and all four must come from one and the same model call. The default layout is for a fresh start. Either way the state belongs on disk, because the loop covers many rounds and may cross sessions, has to survive an interruption, and should leave a history that the user can inspect.

**"The default file names are suggestions."** Only the location is negotiable. The working directory may leave `.claude/hillclimb/<flow>/` for any spot that suits the repository, but the report generator reads the tree itself, so names such as `_state.json`, `baseline/` and `results.jsonl` and the field names inside them stay exact. One tolerated variation is that `prompt_id` in `results.jsonl` may be spelled `id` or `case_id`.

**"The first metric listed is always the headline."** Position decides only when no metric has kind `binary`. If one or more do, the first of them leads the report. The `metrics` list in `_state.json` and its companion `perf_fields` are optional overrides, and the report infers both from the data when they are absent.

**"`best.round` of 0 means nothing was recorded."** Zero is a real value that names the baseline run:

```json
"best": {"round": 0, "test_score": 0.62}
```

The index is zero-based, so the first modified variant is round 1.